A game studio's tools programmer runs two helper agents. He wants the one that sorts bug reports pinned to a model he chooses, and the one that reviews designs to always match whichever agent launched it. He assumed that leaving the setting blank meant "same as the parent".

The TypeScript Agent SDK handles both through the optional `model` field of `AgentDefinition`, the type that configures a subagent in code. It accepts an alias such as `'fable'`, `'opus'`, `'sonnet'`, `'haiku'` or `'inherit'`, or a full model ID.

```typescript
const reviewer: AgentDefinition = {
  description: "Use to review level designs",
  prompt: "You review level design documents.",
  model: "inherit"
};
```

With `'inherit'`, the reviewer uses the model of the agent that spawned it. Omitting `model` is a separate case: Claude Code then picks the model in the subagent model order. For the bug sorter, he sets a value such as `model: "haiku"`.